**A snippet I found online calls Claude's batch methods in Go with just `(ctx, id)`. Can I trust it?**

Don't copy those calls as written. In the Go SDK, each Message Batches API method that takes a batch ID also takes a params struct right after it, and the struct is required even when you have nothing to put in it. Every method has its own struct type, so pass the empty literal that matches:

```go
batch, err := client.Messages.Batches.Get(ctx, id, anthropic.MessageBatchGetParams{})

stream := client.Messages.Batches.ResultsStreaming(ctx, batch.ID, anthropic.MessageBatchResultsParams{})
```

Cancelling follows the same pattern, with `anthropic.MessageBatchCancelParams{}` after the ID in `Cancel`. To repair the snippet, add the third argument to each of these calls.